**Q: How are the Claude Ship agents paid for? And if costs climb, can I just switch off usage credits?**

The Claude Ship agents are billed on tokens through usage credits, separately from the usage included in your plan. Switching off usage credits will not halt them: turning off usage credits doesn't stop an agent that is on. The two agents announced in public beta on November 23, 2026, are PR Steward and Claude Approvals. An Owner can turn Claude Approvals off. PR Steward is turned on by an admin per repository in organization settings and has no spend limit of its own until you set one.